**Prompt cache reads on the Claude Fable and Claude Mythos 5.2 models**

Prompt cache reads, the tokens a request takes from the prompt cache, are priced per model. Claude Fable 5.2 bills them at $0.20 USD per million tokens, and so does Claude Mythos 5.2, which is restricted to organizations verified by Anthropic. On Claude Fable 5 and Claude Mythos 5, the figure is $1 USD per million tokens. These numbers describe those four models only, so neither should be assumed for any other Claude model.